# How to finish a group mappings setup in Claude or Claude Console

Group mappings let groups in your Identity Provider (IdP) decide each member's role and, optionally, seat type. They work with just-in-time (JIT) provisioning, available for Team plans, Enterprise plans and Console organizations, and with SCIM directory sync, available for Enterprise plans and for Console organizations that have their own parent organization or are joined to an Enterprise parent.

1. **Settle the Primary Owner first if you use SCIM.** SCIM group mappings cannot grant this role. It moves only by manual transfer in Organization settings > Members, so pick the intended person before enabling SCIM.
2. **Put yourself in the right group.** Whoever configures the mappings must belong to a group mapped to Admin or Owner. If you aren't in one, your permissions drop to User.
3. **Place every user in a group.** Everyone who needs access must be in the appropriate groups before you save. They should already be assigned to the Anthropic application in the IdP from the time SSO was enabled.
4. **Check the mappings.** Confirm that each necessary group points to the intended role and seat type.
5. **Click "Save changes."**
6. **For SCIM, confirm what arrived.** Click "Manage SCIM" and open the Directory. The users shown there have synced from the IdP and will be provisioned to Claude or Console.

If Microsoft Entra is your IdP, expect some lag. Entra pushes SCIM changes only every 40 minutes, so a recent edit may not be visible right away.